Office managers use a workspace-finding tool in two ways. Some ask a single thing, like the current day-pass price at one coworking space. Others request a side-by-side review of six providers. With lookups capped at three, the first group is happy and the second gets half-finished tables.

The cap is `max_uses` on Claude's web search tool in the Messages API, which limits searches in one turn. Typical counts guide the choice: a single-fact query usually takes 1–3 searches, while comparative research, or research across multiple entities, can take 10 or more. The tool, which runs `claude-opus-5-6`, can pick a value by request type:

```python
quick = [{"type": "web_search_20250305", "name": "web_search", "max_uses": 3}]
compare = [{"type": "web_search_20250305", "name": "web_search", "max_uses": 15}]
```

Failed searches also count toward the cap, which matters when the number is tight.